**Q: My plan is to flip everyone to "Custom" in Claude Enterprise today and build the roles and groups over the next week. Any problem with that order?**

Yes, reverse it. Members moved to the "Custom" role before setup is complete immediately lose access to all governed features, along with their previous role. "Custom" is the member role that makes a person's permissions come from the custom roles assigned to their groups, so those pieces need to exist first.

Migrate members only after you have:

1. Created your custom roles.
2. Configured admin permissions and connector permissions, if you're using them.
3. Created your groups.
4. Verified that all members are assigned to groups.

With those done, change member roles to "Custom," ideally starting with one pilot team or department.